**Decision guide: filter, group, and bucket width on the legacy usage endpoint**

A Claude Console organization that already uses the legacy Usage and Cost API makes three choices on each call to `/v1/organizations/usage_report/messages`. (New integrations should use the beta Usage and Cost Analytics API.)

**Compare or narrow?** Grouping splits usage along a dimension so the parts can be compared. Filtering keeps only usage that matches a value. Both operations work on API key, workspace, model, service tier, context window, data residency and speed.

Take speed, the dimension that separates fast mode from standard usage. To see both side by side, send `group_by[]=speed`. To look at fast mode alone, send `speeds[]=fast`. The filter accepts `standard` and `fast`.

**One condition or several?** Filters are bracketed query parameters, and a single request can carry several. The string below limits the report to one model, the batch service tier and the 0-200k context window, hour by hour:

```text
models[]=claude-opus-5-6&service_tiers[]=batch&context_window[]=0-200k&bucket_width=1h
```

**How fine an interval?** `bucket_width` sets the time bucket, the fixed interval over which usage is aggregated. Pick it by the question being asked, then check the bucket limits.

| Question | `bucket_width` | Default buckets | Maximum buckets |
| --- | --- | --- | --- |
| What happened minute by minute? | `1m` | 60 | 1,440 |
| What pattern does a day follow? | `1h` | 24 | 168 |
| What goes in the weekly or monthly report? | `1d` | 7 | 31 |